Twenty-seven is the number of tools advertised for handling Bitly links from Claude, with link creation, analytics and organizational management named among the areas covered. The same description asserts that no AI assistant has a more complete link management solution. Both the count of 27 and the claim of completeness come from the Claude marketplace listing for the Bitly plugin.